**Q: If an MCP Task's call closes with an error result, I can assume the job on my MCP server was canceled, right?**

No. In Claude Managed Agents with async tools (beta, header `managed-agents-2026-04-01`), Anthropic's server checks the status of an MCP Task, a long-running MCP call, until it ends. In some cases it closes the call with an error result instead, and the work might still complete on your MCP server.

Your server gets a cancel request when Anthropic's server ends the script, such as at an interrupt, or when the task asks for input, which a session can't give. It gets none when the call reaches its time limit, when your server rejects a status check, or when status checks keep failing.